Web search support and code execution support became per-model facts that a program could query on October 6, 2026. Instead of keeping its own table of which Claude models accept these two tools, an integration could list all models with `GET /v1/models` or look up one with `GET /v1/models/{model_id}`. In either Models API response, the information appeared under `capabilities.server_tools`.